An environment key belongs in a secrets manager in production, but for the demo of Anthropic's `openshell-policy` quickstart, setting `ANTHROPIC_ENVIRONMENT_KEY` in `.env` is acceptable. The key is minted in the Console for the worker environment, so that environment has to exist first. It is created, together with the demo agent, the reviewer and the reviewer's environment, when `ant apply` processes `agents/` and `environments/`. One target does that and maps the worker environment to the `hello` profile:

```sh
make apply
```